# Reply to a New Teammate: Four Things About Our PHP `Shipment` Class

You asked why the class below looks the way it does. It defines the schema for structured outputs, the stable Claude API feature that returns JSON in a set shape, and we use it with the Claude PHP SDK and `claude-opus-5-6`.

```php
use Anthropic\Lib\Attributes\Constrained;
use Anthropic\Lib\Concerns\StructuredOutputModelTrait;
use Anthropic\Lib\Contracts\StructuredOutputModel;

class Shipment implements StructuredOutputModel
{
    use StructuredOutputModelTrait;

    #[Constrained(description: 'Units ordered', minimum: 6, maximum: 120, multipleOf: 6)]
    public int $units;

    #[Constrained(minLength: 2, maxLength: 40)]
    public string $city;
}
```

First, the imports come from three separate namespaces. `Constrained` belongs to `Anthropic\Lib\Attributes`, `StructuredOutputModelTrait` to `Anthropic\Lib\Concerns`, and `StructuredOutputModel` to `Anthropic\Lib\Contracts`.

Second, the skeleton is the one to copy for new models: implement `StructuredOutputModel`, use the trait inside the class body, and declare typed public properties. An attribute constrains the property written directly after it.

Third, this class happens to use every SDK-validated constraint: `minimum`, `maximum`, `multipleOf`, `minLength` and `maxLength`. None of the five survives as a constraint in the schema that leaves our server. The SDK moves each into the field's description and validates Claude's response against it.

Fourth, do not tell anyone that the API guarantees 6 to 120 units. Claude sees that range only as description text, and the SDK performs the check. The one argument here that is sent in the schema as written is `description: 'Units ordered'`. If you later touch our Ruby code, the counterpart of that argument in the Claude Ruby SDK is the `doc:` keyword.